`ANTHROPIC_IDENTITY_TOKEN` needs a newly minted OIDC JWT when you rotate the token of a Claude Platform MCP tunnel (research preview) on Docker Compose with programmatic access, because the JWT from install will have expired. Two identifiers accompany it:

```bash
export ANTHROPIC_FEDERATION_RULE_ID=fdrl_...
export ANTHROPIC_ORGANIZATION_ID=00000000-0000-0000-0000-000000000000
export ANTHROPIC_IDENTITY_TOKEN=...
```

The setup component authenticates with Workload Identity Federation, which leaves no API token to revoke.